**I'm new to the Unwrap plugin and want to work with the feedback itself, the entries and the data. Which tool names should I be looking for?**

Four of the tools on Unwrap's Claude marketplace listing concern feedback entries and feedback data:

- `sample_feedback_entries`
- `analyze_entry_text`
- `classify_feedback_entries`
- `query_feedback_data`

Three of them have "entry" or "entries" in the name, paired with the verbs sample, analyze and classify, while the fourth pairs query with feedback data. Unwrap is a plugin for searching and analyzing customer feedback, and these four belong to its list of 24 tools. The listing shows the names without explaining their inputs or outputs.